When a transaction has several outflows but exactly one inflow, a TRES Finance flow diagram places that single inflow arrow at `node_centre_y`, the vertical centre of the wallet and contract nodes. In general, arrows from wallet to contract go on the left, arrows from contract to wallet go on the right, and rows sit 34px apart around the centre. For N non-gas arrows, the first row is at node_centre_y - ((N-1) × 34) / 2. This layout is specified by the `tres-tx-story` skill for Claude Code.